**Q: Promptless plugin for Claude: which tools handle the doc files themselves?**

Six tools on the Promptless listing in the Claude marketplace have names that refer to documentation collections, files or search:

- `list_doc_collections`
- `list_documentation_files`
- `read_documentation_file`
- `search_documentation`
- `edit_documentation_file`
- `write_documentation_file`

Going by the names, two are for listing (collections and files), one reads a file, one searches, and two change content, with edit and write offered as separate tools. They correspond to the listing's tagline, "Search, read, and edit your documentation," and to its statement that Claude can search across every page and read and edit content directly once Promptless is connected.